**Reference: The 20 Mixpanel Connector Tools, Sorted by Verb**

The Mixpanel connector for Claude supplies 20 tools, which are named operations that Claude can use on a user's Mixpanel data. Each name begins with a verb, and sorting by that verb gives a quick way to learn the full set.

| Verb | Count | Tools |
|---|---|---|
| Get | 11 | Get-Projects, Get-Events, Get-Event-Details, Get-Property-Names, Get-Property-Values, Get-Issues, Get-Lexicon-URL, Get-Query-Schema, Get-Report, Get-Dashboard, Get-User-Replays-Data |
| Edit | 2 | Edit-Event, Edit-Property |
| Create | 2 | Create-Tag, Create-Dashboard |
| List | 1 | List-Dashboards |
| Run | 1 | Run-Query |
| Rename | 1 | Rename-Tag |
| Delete | 1 | Delete-Tag |
| Dismiss | 1 | Dismiss-Issues |

Sorting by subject produces three groups instead. Seven tools concern projects, events and properties: Get-Projects, the three event tools (Get-Events, Get-Event-Details, Edit-Event) and the three property tools (Get-Property-Names, Get-Property-Values, Edit-Property). Six concern tags, issues and Lexicon: Create-Tag, Rename-Tag and Delete-Tag for tags, Get-Issues and Dismiss-Issues for issues, and Get-Lexicon-URL. The remaining seven concern queries, reports, dashboards and replays: Get-Query-Schema and Run-Query, Get-Report, the dashboard trio of List-Dashboards, Get-Dashboard and Create-Dashboard, and Get-User-Replays-Data.

A few patterns stand out when the two views are compared. More than half of the names start with Get. Delete-Tag is the only tool with Delete in its name, and Rename-Tag is the only one with Rename. Edit appears only with events and properties, while Create appears only with tags and dashboards. Groups of seven, six and seven add up to the total of 20.